**I'm filling in a config allowlist for message threads. What goes in it from the Claude 5 generation?**

Thirteen 5-series IDs, plus one preview model. Message threads are the Messages API beta, enabled by the header `message-threads-2026-08-12`, that lets later turns send only new messages. The supported IDs by family:

- Opus: `claude-opus-5`, `claude-opus-5-5`, `claude-opus-5-6`
- Sonnet: `claude-sonnet-5`, `claude-sonnet-5-5`, `claude-sonnet-5-6`
- Haiku: `claude-haiku-5-5`
- Fable: `claude-fable-5`, `claude-fable-5-1`, `claude-fable-5-2`
- Mythos: `claude-mythos-5`, `claude-mythos-5-1`, `claude-mythos-5-2`

Add `claude-mythos-preview`, which is supported as well. Haiku has a single 5-series entry, so don't derive the list by pattern from the other families. Several 4-series models also support threads, among them `claude-opus-4-8` and `claude-sonnet-4-6`.